**I thought skills in Claude Code were standalone things. Can they really work together with subagents or with CLAUDE.md?**

They can, and both pairings are established patterns. In Skill + Subagent, a skill spawns subagents, which are workers with their own isolated context, to do parallel work. An `/audit` skill, for example, can kick off security, performance, and style subagents.

In CLAUDE.md + Skills, the work is split by how often the content is needed. CLAUDE.md loads every session and holds always-on rules, such as "follow our API conventions". A skill holds the reference material, in this case the full API style guide, which loads on demand.